**What disappears when a Claude Enterprise project reaches its retention limit?**

*Q: One of our old team projects in Claude is getting close to the retention cutoff our Owner set. We're on Enterprise. I'm hoping only the project shell gets removed and the conversations drop back into my normal chat list. Is that how it goes?*

A: Unfortunately not. When a project reaches the end of its custom retention period on a Claude Enterprise plan, the project is deleted including any chats and artifacts within it. None of it can be recovered afterward. The project's period runs from its last update, which includes creating a chat in it or modifying its knowledge base, so use that date to work out how much time remains.